**Separate usage allowance for Claude Duet, or shared?**

Shared. The work you do with Claude Duet, Anthropic's proactive agent for work, uses the same limits in your plan as Claude and Claude Code. How much a task uses depends on what you hand over. Anthropic notes that more complex tasks can use more than a typical conversation, and it gives building a financial model as an example. If you also rely on Claude or Claude Code, bear in mind that demanding Claude Duet tasks count against the limits those products use.